**Where do I send a vuln report for anthropic-sdk-rust?**

You have two options under the security policy of the Anthropic SDK for Rust, whose code lives in the anthropics/anthropic-sdk-rust repository on GitHub. The first is email, addressed to security@anthropic.com. The second is Anthropic's HackerOne submission form, found at this address:

https://hackerone.com/4f1f16ba-10d3-4d09-9ecc-c721aad90f24/embedded_submissions/new

The policy lists the email address first and then says you can also report through the form, so either channel is accepted. What it rules out is a public GitHub issue, which should not be used for a security vulnerability in this project.